**Every new store gets its own subdomain**

A bakery franchise publishes each shop's opening hours on a separate subdomain, and the developer edits Claude's permitted host list whenever a shop opens. On the supplier's site, meanwhile, Claude should read only the price list pages.

Both needs are handled in the `match` object of a Claude Tag domain entry, a Bundle rule that allows or blocks requests to hosts. That object has five fields: `hosts`, `ports`, `methods`, `path_patterns`, and `condition`.

For the shops, a wildcard host in `hosts` matches subdomains. For the supplier, path patterns in `path_patterns` make the entry match only some paths. Once an entry names a host and allows only some paths, Agent Proxy, Claude Tag's network layer, refuses unmatched requests to that host. These entries are set through the Claude Tag API, which is in beta and restricted to Claude Enterprise organizations.